A customer support lead at a toy brand is looking into one shopper's record. She needs to know exactly what was in a particular order, and she also wants to find out when purchase sharing was switched off and who did it.

Subtotal: For Brands, the Claude plugin for the verified retail purchases that consumers choose to share through Subtotal, offers both views. She can open a single purchase to see its items, prices and quantities. She can also see a connection's activity history, which shows when the connection was created, activated or disconnected, and by whom. The plugin's tool list includes `get_purchase` and `get_connection_activity`, whose names match these two tasks. What she sees is scoped to her own team's data and access settings, according to the plugin's listing, and she needs a Subtotal account with an active plan.